A short drop to a single server is expected at the end of restarting stopped, autoscaled servers in self-hosted Claude Managed Agents on Kubernetes. It happens when the server's `helm upgrade` runs a second time, in its plain form, to turn autoscaling back on. That run waits until the servers are ready from a first run, which disables autoscaling and sets two replicas. The first run, and any retry of it after a failure, carries these extra options:

```bash
--set server.autoscaling.enabled=false --set server.replicas=2
```